**`POST /slack_channels/{id}` in the Claude Tag API**

`POST /v1/organizations/claude_tag/slack_channels/$CHANNEL_ID` changes the settings of a Slack channel that is set up for Claude, where `CHANNEL_ID` is the channel's `slch_` ID. Send only the settings you want to change. The example below turns Claude off. In a channel shared across Enterprise Grid workspaces, use other controls to keep Claude out. The Claude Tag API is in beta and requires a Claude Enterprise plan.

```bash
curl -X POST \
  "https://api.anthropic.com/v1/organizations/claude_tag/slack_channels/$CHANNEL_ID" \
  -H "content-type: application/json" \
  -H "x-api-key: $ANTHROPIC_API_KEY" \
  -H "anthropic-version: 2026-10-21" \
  -H "anthropic-beta: experimental-claude-tag-2026-10-21" \
  -d '{"settings": {"enabled": false}}'
```